**Q: So far I've only sent prompts to Claude. Which APIs cover the organization side, meaning managing and overseeing how we use the platform?**

Three Claude Platform interfaces are intended for administration and governance:

- the Admin API
- the Usage and Cost Analytics API
- the Compliance API

When the job concerns your organization's use of the platform rather than the content of a request to Claude, start with these three. Platform features such as batch processing, prompt caching and custom tools serve a different purpose: they shape how an application's requests to Claude are processed. A developer writing a chatbot works mostly with those features, while someone building internal oversight tooling works with the three APIs above.